**Cheap sub-tasks without switching the main loop**

Take an agent with a long cached history that needs a few log files summarized. Routing that one turn to a cheaper Claude model would find no usable cache, as an entry written for one model isn't read by another. Handing the summary to a subagent on the cheaper model leaves the main loop on its original model, where the cached prefix still matches. The reason is that Claude API prompt caches are model-scoped, and no message placed in `messages[]` can make a model switch cache-preserving.